**Q: My students often solve the same problem with different equations, and all of them can be valid. Does the `k12-lesson-plan-creation` skill account for that in a math plan, or will I only see one answer?**

It accounts for that through look-fors in the Explore phase. A look-for names a student response, says why it matters and says what to do with it. The math guidance in this skill, part of Anthropic's k12-teacher-skills repository, calls for 3 or more of them in Explore. If the anchor task admits more than one correct response or equation, one look-for must say so explicitly, so that the teacher accepts all of them. That extra requirement applies only when the task does allow several correct answers.